**The EFS CloudFormation template wants a `RoleDigest`. I assumed it's just a unique suffix, so can I generate 20 random hex characters?**

A random value will not work. In the Enterprise Frontier Safeguards (EFS) storage template, `RoleDigest` is 20 characters (digits and lower-case a to f) derived from one Anthropic organization ID, user profile ID and bucket name. It goes into the role names, and Anthropic cannot find the roles under any other value. Compute it in bash or zsh:

```bash
printf %s 'anthropic-efs:<OrganizationId>:<UserProfileId>/<BucketName>' |
  sha256sum | cut -c1-20
```

When there is no user profile ID, drop `<UserProfileId>` along with the colon in front of it, or take the value from the Claude Console. With a user profile ID, use this command. On a Mac lacking `sha256sum`, substitute `shasum -a 256`.